**Q: How do I tell which data set an export contained? Some of our older Compliance API export records don't seem to say.**

Check `export_type`. In the Compliance API activity feed (GET `/v1/compliance/activities`), the `org_data_export_started`, `org_data_export_completed` and `org_data_export_accessed` activities all have this optional field, and its value is `"conversations"`, `"workbench"`, `"unspecified"` or null. On the completed activity it tells you which data set was exported, and on the accessed activity which data set was downloaded. The gap in your older records is expected: on those two activities the field is absent from records written before it was introduced, so a missing `export_type` is not a sign of a malformed entry.